**My team deploys through Amazon Bedrock. A colleague says the live preview feature for Managed Agents only works on Anthropic's own API. True?**

That's mistaken. Event deltas, which let a Claude Managed Agents client show response text while the model is still producing it, are available on four platforms:

- Claude API
- Amazon Bedrock
- Claude Platform on AWS
- Claude Models on Google Cloud (Anthropic managed)

The status is beta on every one of them, Bedrock included. The beta header that covers the feature is `managed-agents-2026-04-01`. Previews are also off by default, so each stream connection that should receive them has to ask with the `event_deltas[]` query parameter.